**Q: Wrong project number on our External Storage record, and no workspace is using the bucket yet. How do I correct it?**

Delete the External Storage, then register the bucket again with the right number. An External Storage is Anthropic's record of the Google Cloud bucket that you registered through the Admin API for customer-owned storage in Enterprise Frontier Safeguards (beta).

That delete-and-register route is how you change a field in its `provider_config`, so it also covers a mistaken bucket name or region. It applies before any workspace uses the bucket, which is your situation. Use the `id` from the new registration's response in the later setup steps.